**Three special conversations in a capture set**

The capture set for a preserved-thinking diagnosis is the collection of recorded Claude API conversations used to find history edits that invalidate `thinking` blocks on models such as Claude Mythos 5.1 and Claude Haiku 5.5. It should contain three particular cases: a conversation that runs long enough for compaction or truncation to fire, a conversation in which a plugin or tool connects mid-session, and a conversation resumed from storage or after a restart. Each case applies only where the product has that behavior.